# Design note: linking Claude Code telemetry events to session transcripts

## Purpose

Claude Code persists session transcripts in `~/.claude/projects/*/*.jsonl` files. A pipeline can match OpenTelemetry events to transcript entries through the `message.uuid` attribute, but its meaning depends on the event. The transcript entry format is internal to Claude Code and changes between versions, so these joins are version-specific and can break on any release.

## Prompts

On `claude_code.user_prompt`, `message.uuid` is the UUID of the resulting user message and matches the persisted entry. The pipeline handles two exceptions.

- **Command dispatches** carry no `message.uuid`, since a command can produce zero messages or many.
- **Queued prompts** are found elsewhere. From Claude Code v2.1.324, `delivery.mode` equals `"mid_turn"` when the prompt was taken from the queue during a turn, as with a message queued while Claude runs tool calls. A prompt that started a turn has no such attribute. For a `mid_turn` event, search the transcript's `queued_command` attachment entries for the value in `attachment.source_uuid`. Some `mid_turn` events have no matching entry, so a miss is not treated as an error.

## Responses

One API response becomes several transcript entries when it has several content blocks, because Claude Code writes one entry per block. On `claude_code.assistant_response`, `message.uuid` selects one of them.

| Event kind | Entry that `message.uuid` identifies |
| - | - |
| Text reply (no `tool_use_id`) | The last entry, which the next turn's `parentUuid` chains from |
| Message sent with a tool (has `tool_use_id`; v2.1.332 or later) | The entry holding the tool call |